**How cloud platforms treat a Claude user profile ID**

Companies that serve end customers through Claude can give each customer a user profile and attach that profile's ID to the customer's requests. What happens to the ID afterward is not uniform. Only some of the cloud platforms that offer Claude check it on every request, so the behavior a developer observes is determined by whichever platform receives the call. An assumption learned on one platform should not be carried to another.

Amazon Bedrock and Claude Models on Google Cloud (Google managed) behave alike in three respects.

The first concerns form. When an ID is malformed, Claude Models on Google Cloud (Google managed) answers with a `400`. Amazon Bedrock gives the same status, with one condition: this applies on the requests that can carry a user profile ID.

The second concerns enforcement. A user profile may have an open restriction or ban, and both platforms can refuse requests made with that profile's ID while it does. The word is "can": refusal is something an application has to handle, while the absence of a refusal is weak evidence about the profile's standing.

The third concerns identity, and it is where these two platforms say the least. A request that succeeds has not thereby been shown to carry an ID matching one of your user profiles. A developer who sends a request, sees a normal reply from Claude and concludes that the ID is one of theirs has drawn a conclusion that the response does not support.

The location of the ID also differs between the two. Claude Models on Google Cloud (Google managed) reads it from the `anthropic-user-profile-id` header, not the request body, whereas Amazon Bedrock takes it in the request body.